**Q: I'd like to send a fix to Anthropic's claude-tag-plugins repo on GitHub. Is there some legal paperwork I need to deal with first?**

Yes. The claude-tag-plugins repository, which holds plugins that connect @claude to common SaaS services, uses an Individual Contributor License Agreement (CLA), version 2.2. The agreement states that the project is owned and managed by Anthropic, PBC, and that Anthropic must have a signed CLA on file from each Contributor. The stated reason is to clarify the intellectual property license that comes with Contributions from any person or entity. A signature indicates agreement with the license terms the CLA sets out.